Five dollars is the spending cap that a sports-memorabilia dealer wants on one provenance search. The developer recalls a token allowance from earlier Messages API work and assumes it will stop the job.

It would not. `task_budget` on the Messages API is token-denominated and advisory: the model uses it to pace itself within one agentic loop. A Claude Managed Agents session budget is dollar-denominated, hard and platform-enforced, and it caps one session. The amount is an integer string in cents, so `"500"` is $5. In the Python SDK's beta namespace:

```python
session = client.beta.sessions.create(
    agent=AGENT_ID,
    environment_id=ENVIRONMENT_ID,
    budget={
        "type": "limit",
        "max_list_cost": {"amount": "500", "currency": "USD"},
    },
)
```

A budget can only be added at session creation, and usage is priced at public list rates. At the cap the session goes `idle` with `stop_reason: budget_reached`. The request that crosses the cap completes, so the total can land past $5.